Hosting the server, its database, and the workers inside your network does not keep an agent's conversation there. In self-hosted Claude Managed Agents the model runs at Anthropic or at a provider that you choose, so each model call sends out the conversation so far, tool inputs and results included. If you have not configured another inference provider, that traffic goes to the default one, the Claude API.